# **Maximum content size in MB** and the **Provider** field

**Maximum content size in MB** is the Claude Console field that sets how much content each span holds for an OpenTelemetry destination. It lives under **Advanced** in the **Traces** section of the flow for adding a destination. Set **Span content** to **Full content** first, which makes spans include prompts and responses. A related field can pick the value for you: with a partner platform selected as the **Provider**, the Console sets a limit that the platform accepts.